An engineering manager, Ingrid, has to estimate the effort of getting a connection-resumption idea into the Model Context Protocol (MCP). Her planning sheet has a single row that reads "submit idea", and she suspects that is too simple.

Resumption is handled by the MCP Transports Working Group, which evolves MCP transport bindings, and its workflow has four steps:

1. Create a core problem statement in the `modelcontextprotocol/transports-wg` repository, aligning the group on the problem and its requirements.
2. Define a solution together with other interested participants.
3. Review and iterate on the solution to address the group's feedback.
4. Once the group reaches consensus under its decision-making process, present the solution to Core Maintainers as an SEP, the proposal that goes through the SEP process.

Ingrid splits her single row into these four.